`Result` on a `BetaManagedAgentsUserToolConfirmationEventParams` carries your verdict on a paused tool call in Claude Managed Agents (beta): `"allow"` or `"deny"`. `ToolUseID` says which call the verdict covers. In a C# client the verdict comes from a person you ask or from a rule you wrote. Never answer `"allow"` to every paused call, and send `"deny"` when nobody is watching the run.

```csharp
var events = client.Beta.Sessions.Events;
Task Send(BetaManagedAgentsEventParams e) => events.Send(session.ID, new() { Events = [e] });
Task Confirm(string id, bool allowed) =>
    Send(new BetaManagedAgentsUserToolConfirmationEventParams { ToolUseID = id, Result = allowed ? "allow" : "deny" });
```